If the Anthropic SDK for TypeScript constructs a request wrongly during an ecosystem test, the failure surfaces at the very call that sent the request. The cause is the behavior of the suite's local mock server (`mock-server.mjs`), which rejects such a request with a 4xx response. These rejections can be recognized by their message, which begins with `mock:`.